**Sandbox commands gain network access after an update**

An app update alone can give Claude's analysis commands a network connection in Chat in Claude Desktop on third-party (3P). The admin edits nothing, yet commands in the advanced file analysis sandbox begin reaching whatever `allowedEgressHosts` already lists, including in conversations started before the update. Since such commands are unprompted by default and can upload data, the list deserves a review before devices update. The version that brings sandbox network access is Claude Desktop 2.42304.0, and later versions have it too.